**Loopback works but another address does not on a wildcard-bound MCP Inspector**

An MCP Inspector that listens on all interfaces, as it does in a container with `DANGEROUSLY_BIND_ALL_INTERFACES=true`, can be used over loopback with no extra setup. Binding the wildcard does not by itself make other addresses usable, however. The Inspector validates the browser's origin, and a non-loopback origin has to be named explicitly. The setting that names it is `ALLOWED_ORIGINS`.